**Worked Example: Speaking a Prompt on a Claude for Work Account**

Priya uses Claude for Work, one of Anthropic's commercial products, and has a Claude mobile app on her phone. She wants an agenda for a planning meeting and would rather talk than type, so she uses dictation, the mobile app feature for speaking a prompt to Claude.

She says: "Draft an agenda for a thirty-minute planning meeting with three topics: hiring, budget and the spring launch."

Her speech is converted into written words. That text then prompts Claude as though Priya had typed the sentence out herself.

Her colleague Daniel watches and asks whether Anthropic's models will be trained on the sound of her voice. For commercial products such as Claude for Work and the Anthropic API, the answer is no: a user's voice from dictation on the Claude mobile apps is not used by Anthropic for training its models.

Daniel then mentions that he has a personal Claude Pro account and asks whether he can take Priya's answer as his own. He should look up the description written for his type of account. Anthropic's Privacy Center treats dictation data in one article for commercial products and points to a separate one for consumer products. Claude Pro belongs to the consumer group, together with Claude Free, Claude Max, and Claude Code when it is used with those accounts. The statement about voice and training that covers Priya comes from the commercial description.